A smart-kitchen app shows cooking help on a small display, and answers from Claude Fable 5.2 overflow it. The developer turned the model's thinking level down two steps, expecting shorter replies, but they came back about as long as before.

That result is expected. The setting changed was effort, which on Claude Fable 5.2 determines how much the model thinks, how many tool calls it makes, how long a turn takes, and how many tokens it uses. It has little effect on the length of the assistant's responses.

Length and tone are changed through prompting. The developer can add a line like this to the system prompt for new conversations:

```text
Reply in at most three short sentences, in a warm and casual tone.
```

The effort level can then be chosen separately, by testing answer quality and speed against the app's evals.